A live sports-commentary app needs quick replies, and its developer is choosing a model for the agent. Her self-hosted Claude Managed Agents server sends model calls to the Claude API.

Fast mode, requested by setting `speed` to `"fast"` (`Speed` in C# and Go), is the option to use, and model choice decides whether it takes effect. With the `anthropic` inference provider, or with a model gateway using the `anthropic-messages` format, the server accepts fast mode by default for three models:

- Claude Fable 5.2
- Claude Opus 5.5
- Claude Opus 5

Two other models behave differently. Claude Opus 4.6 accepts the setting yet runs at standard speed, so the app would gain nothing. For Claude Opus 4.8 the server refuses the setting, as the Claude API does. She should pick one of the three listed models; behind a gateway, the provider must also serve that model in fast mode.